The checklist for estimating Claude API cost from code has eleven entries. They are the prefix (system prompt and tool schemas), inlined reference material, tools, the agent loop, dynamic workflows in Managed Agents, media, output, model and effort, caching, latency tolerance, and price modifiers. Each entry is a question put to the application's request-building code, for example how many turns deep the loop runs or whether some work could batch. Working through the list shows where tokens go and which cost levers suit this particular workload.